# How to move beta Skills code past Anthropic Python SDK 1.2.0

Version 1.2.0 of the Anthropic Python SDK, released on 2026-08-27, changed the beta Skills namespace, `client.beta.skills`. Code written for an earlier version needs four checks.

1. **Expect the generally available (GA) shapes.** In 1.2.0, `client.beta.skills` stopped sending the `skills-2025-10-02` header, and `client.beta.files` stopped sending `files-api-2025-04-14`. Both began returning the same shapes as `client.skills` and `client.files`, with `Beta`-prefixed type names under `anthropic.types.beta`. Raw HTTP requests that still sent those headers kept receiving the beta shapes.

2. **Update type names.** `BetaSkill` became the Skill object that `client.beta.skills.create()`, `retrieve()` and `list()` return, in place of `SkillCreateResponse`, `SkillRetrieveResponse` and `SkillListResponse`. Skill versions became `BetaSkillVersion` and `BetaDeletedSkillVersion`, replacing the `Version*Response` types. The name `BetaSkill` had belonged to the Beta Messages container skill reference, which has `skill_id`, `type` and `version`; that type was renamed `BetaContainerSkill`. The request-side `BetaSkillParams` kept its name.

3. **Rename fields.** Replace `display_title` with `display_name`, both when reading a `BetaSkill` and in the keyword passed to `create()`. Replace `latest_version` with `latest_version_id`. Address a `BetaSkillVersion` by its `id`, which has the form `skver_…`, because the Unix-timestamp `version` field was removed.

4. **Review every delete call.** Before 1.2.0, `client.beta.skills.delete()` was refused while any version of the Skill existed. The 1.2.0 release made it delete the Skill together with all of its versions, so code that relied on the refusal to protect versions lost that protection. The return type changed from `SkillDeleteResponse` to `BetaDeletedSkill`.

After step 3, a listing loop reads the new fields:

```python
for skill in client.beta.skills.list():
    print(skill.display_name, skill.latest_version_id)
```